Marcus, a freelance event planner, jumps between budgets, guest lists and vendor messages, with different connected services behind each. He has no wish to think about which ones belong in a given chat, and asks whether he must configure something before starting.

He can leave things as they are. Claude's **Tool access** setting controls how connectors, the services linked to Claude, get loaded into a conversation, and its default mode is **Auto**. In Auto, Claude decides dynamically which connectors to load based on what Marcus is working on. It is the best starting point for most users.

If he has switched a conversation to another mode and wants Auto back, he clicks the "+" button in the chat's lower left corner, mouses over "Connectors," then "Tool access," and selects Auto.